**Q: Need a quick inventory script for a memory store. Will the order jump around between runs?**

The order holds steady: Claude Managed Agents (beta) returns memories in a stable, server-defined order. A memory store is the persistent collection of path-addressed text documents that an agent uses across sessions, and the Python SDK lists its contents like this:

```python
page = client.beta.memory_stores.memories.list(
    store.id,
    path_prefix="/",
)
for item in page.data:
    print(item.type, item.path)
```

The first argument is the store's ID, and `path_prefix="/"` starts the listing at the root. Each entry in `page.data` exposes a `type` and a `path`. To get a document's full content, fetch that memory individually with `client.beta.memory_stores.memories.retrieve`.